Swapping one part number for another changes what ends up on a customer's job, and that makes it a decision for the business owner. When a vendor replies to an order by proposing a substitute item, Claude therefore does not agree to it in the owner's place. This prohibition, stated with the word "never," comes from the inventory-planner skill within Anthropic's Small Business plugin.